Midway through the year, Hannah's situation has changed since she first described herself to her study tool. An output also just told her that it relied on a default setting she ought to adjust, and she wants to know how.

Hannah uses the law-student plugin from Anthropic's claude-for-legal repository. Its study profile is meant to improve with use and is stored here:

```
~/.claude/plugins/config/claude-for-legal/law-student/CLAUDE.md
```

The message she saw is intended behavior, since skills say when an output used a default that should be tuned. She has three ways to update the profile. She can re-run setup with `/law-student:cold-start-interview`, edit the `CLAUDE.md` file directly, or tell a skill to record a new position. The profile survives plugin updates, so her changes stay in place.